# How to set up the local Microsoft 365 connector with the one-command registration

This procedure configures the Microsoft 365 server built into Claude Desktop on 3P, using a generated command to create its Microsoft Entra app. The Enterprise Admin Console shows the command. The in-app configuration window shows it in Claude Desktop 20.24353.0 or later.

1. Start the entry. In the Enterprise Admin Console, go to **Organization settings > Desktop 3P > Connectors** and select **Add** under **Managed MCP servers**. In the in-app configuration window, open **Connectors** and select **Add server**. Either way, choose **Microsoft 365** under **Built-in servers**.
2. Set **Tenant ID**, **Access**, and **Azure cloud**. Azure cloud defaults to `global` and also accepts `us-gov-high` or `us-gov-dod`. An empty Access field means standard read access, and listing scopes makes the request explicit.
3. Under **Client ID**, open **Create the Microsoft Entra app with a command**.
4. Run the command in Azure Cloud Shell (Bash) as a Microsoft Entra administrator. It registers the app, approves the app's permissions for everyone in your organization, and prints the tenant ID and the client ID.
5. Enter the printed client ID in **Client ID**. Leave **Sensitivity labels** empty, or list the labels to block.
6. Apply a tenant Conditional Access policy that blocks the device-code authentication flow, scoped to All resources. The command leaves this protection against device-code phishing to you.
7. Deploy. In the admin console, **Save changes** deploys the configuration. In the configuration window, select **Test this connection** to confirm that the server starts and lists its tools, select **Save Changes**, and then distribute the configuration with your device-management tool.